`forceLoginOrgUUID` is a Claude Code managed setting that blocks login to any organization other than the one named. IT should deploy it with the Enterprise organization's UUID in every migration from Claude Console to Claude Enterprise:

```json
{"forceLoginOrgUUID": "<enterprise-org-uuid>"}
```

Deliver it endpoint-managed, meaning as a file on the device or an MDM policy. Server-managed settings, which are defined in the admin console, arrive only after sign-in and so cannot stop a wrong first login. Organizations that use server-managed settings as well must set the key there too, because the channels don't merge.